**Can the Messages API discard invalidated thinking blocks on Claude Fable 5.2 rather than fail?**

Yes, through a beta control. Send the `thinking-binding-controls-2026-08-01` beta header and set this request field:

```text
thinking.block_binding.prefix_mismatch_behavior = "drop_block"
```

Claude Fable 5.2 uses preserved thinking, so thinking blocks become invalid when the system prompt, the tools, or an earlier message ahead of them changes between requests. The Messages API's default response is to reject such a request. With `"drop_block"`, it removes the invalid blocks, matching what the Message Batches API does by default.

Dropped thinking can lead the model to think again and use more output tokens, so measure that on your tasks before depending on the setting.